A procurement manager needs one number altered in a supplier agreement: 30 days becomes 60. The docx skill in Anthropic's November 2025 article on creating Skills shows Claude a bad and a good way to record this as a tracked change, where `<w:del>` marks a deletion and `<w:ins>` an insertion.

```python
# BAD - Replaces entire sentence
'<w:del><w:r><w:delText>The term is 30 days.</w:delText></w:r></w:del><w:ins><w:r><w:t>The term is 60 days.</w:t></w:r></w:ins>'

# GOOD - Only marks what changed, preserves original <w:r> for unchanged text
'<w:r w:rsidR="00AB12CD"><w:t>The term is </w:t></w:r><w:del><w:r><w:delText>30</w:delText></w:r></w:del><w:ins><w:r><w:t>60</w:t></w:r></w:ins><w:r w:rsidR="00AB12CD"><w:t> days.</w:t></w:r>'
```

The bad edit deletes and reinserts the whole sentence. The good edit deletes only "30", inserts only "60", and keeps the original `<w:r>` runs of text around them. The skill prefers it because repeated unchanged text is harder to review and appears unprofessional.